# Troubleshooting a Python migration to the Claude Agent SDK

The Claude Code SDK for Python is now the Claude Agent SDK. These entries cover situations that come up while switching a project over.

## pip prints a warning during the uninstall

You ran the first migration command, `pip uninstall -y claude-code-sdk`, and saw this line:

```text
WARNING: Skipping claude-code-sdk as it is not installed.
```

The message means that the old package is absent from the environment. It is expected in that case and needs no fix. Continue with the install:

```bash
pip install claude-agent-sdk
```

## A dependency file still names the old package

Look in `requirements.txt` and `pyproject.toml`. Wherever `claude-code-sdk` is listed, replace it with `claude-agent-sdk`.

## Source files still import `claude_code_sdk`

The rename touched the import module as well as the pip package. The package went from `claude-code-sdk` to `claude-agent-sdk`, and the module went from `claude_code_sdk` to `claude_agent_sdk`. Update all imports to the new module.

## The code still refers to `ClaudeCodeOptions`

That type, which holds settings such as the model and permission mode, was renamed `ClaudeAgentOptions`. The rename is one of the breaking changes in v0.1.0 and is listed for the Python SDK. Change the import line and every place that constructs the object:

```python
# Old (claude-code-sdk)
from claude_code_sdk import query, ClaudeCodeOptions

options = ClaudeCodeOptions(model="claude-opus-4-7", permission_mode="acceptEdits")

# New (claude-agent-sdk)
from claude_agent_sdk import query, ClaudeAgentOptions

options = ClaudeAgentOptions(model="claude-opus-4-7", permission_mode="acceptEdits")
```

The arguments in this example, `model` and `permission_mode`, carry over as written.